`session.thread_status_idle` is the event to break on when draining a per-thread event stream in Claude Managed Agents (beta). A per-thread stream carries the events of one agent's thread and is opened in Python like this:

```python
client.beta.sessions.threads.events.stream(thread_id, session_id=session_id)
```

The event includes a `stop_reason` with the same shape as the one on `session.status_idle`. Check it as you would for that session-level idle event.